**Getting access to Claude Mythos 5 and addressing it on each platform**

Claude Mythos 5 cannot be called simply by knowing its name. Anthropic makes it available only to organizations that have been verified through one of its verification programs, and the Cyber Verification Program is one example. The steps below go from deciding you need the model to configuring a request.

1. **Confirm the fit.** Claude Mythos 5 is the same model as Claude Fable 5, with identical specifications and prices. The Mythos version is offered for defensive cybersecurity work, and Anthropic describes it as the most capable model for cybersecurity and biology research.

2. **Apply.** Request access by applying to the verification program that covers your organization's use case.

3. **Pick the ID for your platform.** Four platforms share one string, and Amazon Bedrock adds a prefix.

| Platform | Model ID |
| :-- | :-- |
| Claude API | `claude-mythos-5` |
| Microsoft Foundry | `claude-mythos-5` |
| Claude Models on Google Cloud (Google managed) | `claude-mythos-5` |
| Claude Models on Google Cloud (Anthropic managed) | `claude-mythos-5` |
| Amazon Bedrock | `anthropic.claude-mythos-5` |

4. **Note the lifecycle dates.** The model was released on June 9, 2026, and its status is Active (verification required). Retirement will come no sooner than June 9, 2027, which is an earliest possible date and not a scheduled one.

5. **Check the newer model.** Claude Mythos 5.2 has succeeded Claude Mythos 5 as the current Mythos model. Anthropic publishes a migration guide that covers what changes when moving from Claude Mythos 5 to Claude Mythos 5.2.